**How Claude tells its work from other messages**

Before replying without a tag, Claude has to sort the messages that belong to it from those it should stay out of. That sorting is possible when the channel is about one job, because the job marks out what counts as Claude's work. This is why a focused channel is the setting in which Claude Tag's untagged replies, the ones sent with no @-mention, pay off.